**Adversity as a Feature of Research Projects**

Anthropic's knowledge-work-plugins repository on GitHub includes a Bio-Research plugin, and that plugin contains a skill called scientific-problem-selection. One of the skill's reference files is Skill 6, "Adversity Response Planning," subtitled "The Adversity Feature." Its purpose is to help researchers prepare for the crises their projects will inevitably meet and to reframe those crises as opportunities.

The term "adversity feature" is likened to a "rock garden" on a mountain bike trail. In this view adversity is not an obstacle but a chance to develop skill and improve the project. The core principle reads: "Capitalize on the 'adversity feature'".

Two claims support that principle. The first is that adversity is inevitable, since almost every project suffers an existential crisis or a sharp turn. The skill names six common causes: technology doesn't work as advertised, biological assumptions prove false, the researcher gets scooped, a key collaborator leaves, funding runs out, or the results don't support the hypothesis.

The second claim is that adversity is opportune, because two valuable outcomes become possible. A researcher can fix the problem and upgrade the project at the same time, and can also develop the ability to reason a way out, which the skill calls the best growth opportunity. It gives five reasons for regarding a crisis this way. A crisis forces deep thinking about alternatives. It removes sunk-cost bias, because the path is blocked anyway. It often leads to better projects than the original plan, it builds critical problem-solving skills, and it makes the researcher resourceful.